**Q: I figured the Earnings Analysis Skill in Claude for Financial Services just writes a one-page recap for any ticker. Is that right?**

No, it does more than a recap, and its scope is narrower. The Earnings Analysis Skill creates equity research earnings update reports on quarterly results for companies already under coverage. For a new name, the initiating coverage research Skill is the match.

The output is a fast-turnaround 8-12 page document (3,000-5,000 words) with summary tables and charts. It focuses on beat/miss analysis, key metrics, updated estimates, and a revised thesis.

Suggested sources are earnings call transcripts (Aiera), investor presentations (Daloopa, Aiera), and public company fundamentals (FactSet/CapIQ/Daloopa). The Skill is in research preview, for Claude for Financial Services users who sign up on the waitlist.